A portfolio manager watching Claude assemble a long stock report notices that the financial analysis, valuation and appendices get built before the opening page. She asks whether something was skipped.

Nothing was. In the report assembly workflow (Task 5) of the initiating-coverage skill, from the equity-research plugin in anthropics/financial-services, Page 1, the Investment Summary, is written in Phase F. The instruction reads "NOW write Page 1 - after all analysis complete". Its 3-4 detailed bullets are meant to synthesize the entire report, which is possible once the analysis exists. The same phase adds the header, rating box, financial summary table and stock price chart. Phase G follows: Claude auto-generates the table of contents and adds page numbers to all pages.